# What the match fields mean when you leave them out (Claude Tag)

Every domain entry in a Claude Tag Bundle pairs an action, `allow` or `block`, with a `match` object that selects Claude's network requests. The object has five fields: `hosts`, `ports`, `methods`, `path_patterns`, and `condition`. A wildcard host extends an entry to subdomains, and path patterns confine it to some paths. The Claude Tag API is in beta, for Claude Enterprise organizations only.

Omitted fields receive defaults, and the create response displays them. An allow entry sent with one host returns this `match`:

```json
{
  "hosts": ["status.example.com"],
  "ports": [443],
  "methods": ["GET", "HEAD", "OPTIONS"],
  "path_patterns": null,
  "condition": null
}
```

It sits inside a `bundle_domain` object, next to an `apr_` ID, `bundle_id`, `action`, `read_only`, `created_at`, and `updated_at`.

The allow default is narrow, and the narrowness has a side effect. Ordinarily, a request that matches no entry or credential follows the network access setting of the channel's environment, the sandbox that Claude works in. An entry that allows only some methods or paths ends that fallback for the host that it names: Agent Proxy, Claude Tag's network layer, refuses whatever goes unmatched. On a host that the environment already allowed, the new entry can thus cause `POST` requests to be refused or break client certificates. The remedy for a lost method or port is to list it in the match fields.

The block default runs the other way and matches every port, method, and path. Cutting it down to part of a host makes it less dependable and can break some tools. Even at full width it misses some routes, such as a page opened with Claude's fetch tool.